`anthropic.beta.messages.toolRunner()` is the beta method in the Anthropic TypeScript SDK that automatically invokes runnable tools. A runnable tool is created with one of the SDK's tool helper functions, which simplify tool creation and support three kinds of validation: JSON Schema, Zod or Standard Schema. `betaZodTool` is the helper for Zod. Tools built this way go in the `tools` array passed to `toolRunner()`.